Your key management service might keep refusing a customer-managed encryption key, or a customer-owned storage bucket might fail Anthropic's daily check. Organization webhooks, in beta on the Claude API, have event types for these failures and for the recoveries that follow. A third group reports restrictions and bans on user profiles beginning or ending, though those events aren't being sent. An endpoint gets the types you put in its `enabled_events` list, which you supply on create or update.